PHP stops with a missing-class error each time a family-history hobbyist runs her script, which has Claude tidy up transcribed letters. She wants every call printed to the terminal as an OpenTelemetry span, and she guessed the namespaces, placing all the tracing classes under one prefix.

A console tracing setup for the Anthropic PHP SDK uses six imports from three roots:

```php
use Anthropic\Client;
use OpenTelemetry\API\Trace\Propagation\TraceContextPropagator;
use OpenTelemetry\SDK\Sdk;
use OpenTelemetry\SDK\Trace\SpanExporter\ConsoleSpanExporterFactory;
use OpenTelemetry\SDK\Trace\SpanProcessor\SimpleSpanProcessor;
use OpenTelemetry\SDK\Trace\TracerProvider;
```

`Client` comes from `Anthropic`. `TraceContextPropagator` is the only one under `OpenTelemetry\API`, while `Sdk`, `ConsoleSpanExporterFactory`, `SimpleSpanProcessor` and `TracerProvider` are under `OpenTelemetry\SDK`. The exporter factory and the processor each have their own sub-namespace, `SpanExporter` and `SpanProcessor`. With these lines in place, the script can build the provider, register it through `Sdk::builder()`, and create the client.